**The merge left the imported folder behind**

After merging an imported duplicate in Claude Desktop on third-party (3P), the existing project may lack the folder with the duplicate's imported files, since versions earlier than 20.10192.0 don't attach it. You can attach it by hand from the existing project's page. The folder usually appears in a **Recent** list, which may first require selecting **Choose a folder**; should it be missing there, **Choose a different folder** is the fallback. All of these options come from clicking **Add** beside the **Folder** row.